The project number is the identifier that Anthropic's Verification Portal uses to list a linked Google Cloud project. It differs from the value that you supply at the start: the linking form takes the project ID, not the project number. After verification, the portal's listing therefore shows the number in place of the ID that you typed.